**Q: For debugging, can I ask Claude in Slack to POST the JWT bearer grant to our token endpoint itself so I can watch what happens?**

No. With a Claude Tag authorization server connection, the exchange of Claude's short-lived identity token for one of your OAuth 2.0 access tokens is carried out by Agent Proxy, which sits outside Claude's sandbox. Claude therefore can't perform the exchange itself. Agent Proxy holds the access token and attaches it as an `Authorization: Bearer` header to Claude's requests to the connection's allowed hosts. To see an exchange, ask Claude in a new thread, in a channel where the connection applies, to call one of your APIs, then look for the grant in your authorization server's logs.